The API settings page in claude.ai (https://claude.ai/admin-settings/api-access) is where you delete an Enterprise Admin API key, the key that programs use to manage a Claude Enterprise organization. In the claude.ai menus it appears as **API** under **Organization settings**. The same page has the **Keys** section where these keys are created. During a replacement, delete the old key here last, once the program has moved to the new key and its calls succeed. Console Admin API keys are deleted in the Claude Console instead.